**I'm a little nervous about letting Claude work in our books. With the TRES Finance cost basis skill, is it supposed to ask me before it changes anything?**

Yes. The tres-cost-basis skill in the TRES Finance plugin for Claude Code has a guardrail named "Confirm before writes", which tells Claude to always confirm with the user before executing any mutation, meaning any GraphQL write operation. The skill's examples are a strategy change, a reevaluation, spec-ID rules (which choose the specific lot to dispose of), a bulk fiat edit and triggering a calculation. Some of these reach far: a bulk fiat edit writes fiat values to potentially many sub-transactions, and setting spec-ID rules replaces all existing rules for the given outflow sub-transaction.